**Q: Staring at the App integrations list in the Claude Console and I see no revoke button. What am I missing?**

It sits inside a menu. On the App integrations page (`platform.claude.com/keys/app-integrations`), go to the end of the App Attest integration's row, open **More actions** (the three dots), choose **Revoke**, and confirm.

Make sure it's the right row first, because revocation is permanent and covers all of the integration's bundle IDs. The page shows integrations from every workspace in your organization. Read the **Workspace** column to see where each one belongs, or pick a workspace in the **Workspace** filter to show only its integrations.